**Q: As I understand it, the observability piece of an agent stack is useful during evals too, not only after launch. Correct?**

Yes. In the production-ready agent stack described in Anthropic's article "Don't let infrastructure slow down your agent build," the observability platform can be used during evaluations or in production.

Its job is to keep every transcript, recorded with the versions that produced it, and to let experts read those transcripts and say what went wrong. In the article's eval loop, transcripts are stored in the platform, experts review them there, and their new test cases and rule fixes go into the next run. Recording a transcript of every run is also one of the article's three conditions for a production-ready agent.